The 200K line on the context charts of the Claude Cookbook context engineering notebook (March 20, 2026) stands for the context limit of earlier models. It is drawn at 200,000 tokens and labeled "200K: earlier models stop here", because an agent run on one of those models would hard-stop at that size. On a 1M-token window, which Claude Sonnet 4.6 and Claude Opus 4.6 provide, the same run can keep going beyond the line.